Because an experimental Claude API feature may change or disappear, a developer who sends an `anthropic-beta` header has reason to watch for news about it. Updates of that kind appear in the Claude Platform release notes. A problem in a system already running in production calls for a different route. For help with that, the developer contacts support at https://support.claude.com/.